**Code review: asking before GitHub MCP tools make changes**

The hook under review belongs to a Claude Code mod. It handles `tool.check`, the event where Claude Code decides whether a tool call may run, and it covers tools whose names begin with `mcp__github__`.

```javascript
on('tool.check', { tool: /^mcp__github__/ }, async ($, e, next) => {
  const decided = await next(e)
  if (e.isReadOnly || decided.decision === 'deny') return decided
  return { decision: 'ask', reason: 'This tool can change the GitHub repository' }
})
```

**Line 2 is sound.** `await next(e)` yields Claude Code's own decision, an object with `decision` set to `allow`, `ask`, or `deny`. No permission prompt appears during that call.

**The condition on line 3 is written correctly.** `e.isReadOnly` is `true` for a call the tool reports as read-only and is absent for any other call, not `false`, so a truthiness test fits. The `deny` check lets an existing refusal pass through, and every remaining call gets `ask`.

**Read-only calls aren't approved outright, which is the right choice.** The hook returns `decided` for them instead of `allow`. The field is only the tool's own report. For an MCP tool, it means the server set the tool's `readOnlyHint` annotation to `true`.

**If the matcher is widened later,** recall how other tools report. Read, Grep, Glob, and WebSearch mark every call as read-only, and Bash does so when the command passes Claude Code's built-in read-only command check. WebFetch and Agent also report as read-only, although one requests a URL and the other starts a subagent that runs tools of its own.

**One request:** tell users that `e.isReadOnly` needs Claude Code v2.1.304 or later.